A support team lead wants Claude in Slack to post a ticket summary every Monday morning and to remember how her team labels escalations. She has clicked through the settings in claude.ai looking for a form and found none.

No such form exists, because Claude Tag (available on Team and Enterprise plans) doesn't create either thing on a settings page. Channel memory is what Claude Tag remembers for a channel, and a routine is standing work that it runs on its own. People shape both by talking to Claude Tag in the channel, so she tags Claude there and describes the Monday summary and the labels.

An Owner of the Claude organization can review both. Memory files are reached from the ⋯ menu on a workspace's or channel's page, and routines are listed on the Activity page's Scheduled work tab.